**The advisor's role in Claude for Financial Advisors**

Anthropic introduced Claude for Financial Advisors in an article first published on September 14, 2026, the day the advisor plugin became available, and later revised to add more partner connectors. The product is a suite of connectors (links to the systems advisors use) and workflow skills (help with specific tasks) aimed at research, prep and documentation. Anthropic states that investment recommendations, client communications, compliance determinations and other regulated activities remain subject to human review and approval. Several quoted firms describe a similar division of labor.

Ritholtz framed the matter as one of time. "Nobody at Ritholtz is going to be replaced by a chatbot," its quote begins, and it calls the math of the business "hours, not headcount." In Ritholtz's account, the product moves busy work forward across the systems the firm already uses, while the advisor stays in the loop on anything that reaches the client.

Dynasty used a flight metaphor to assign the roles: "Anthropic is the engine, Dynasty is the plane, and the advisor is always the pilot." The result, Dynasty said, is that advisors get their time back rather than another dashboard.

Wealth.com spoke to precision, calling estate and tax the layers of a client's plan "that have to be exact." It described itself as the system of record for clients' estate and tax positions, and said that inside Claude this record can answer questions directly, with each figure tracing back to the document that produced it.